**Seeing each stage's output or fixing the order of steps**

An application sometimes needs to look at what Claude produced halfway through a job, or to guarantee that the work runs through a set pipeline. Most multistep reasoning in current Claude models (Claude 4.6 and later among them) happens internally, through adaptive thinking and the orchestration of subagents, so the mere presence of several steps is seldom a reason to split a request. The need for visibility into intermediate results, or for an enforced structure, is. The technique that serves both needs, breaking the task into sequential Claude API calls, is called explicit prompt chaining.